**Q: One of our participants shares a screen, and I want everyone else in the Zoom Video SDK web session to see it. What does the viewer's side need?**

Receiving a screen share in the Zoom Video SDK for Web is event-driven. Register a handler for `active-share-change` on the client. When `payload.state === 'Active'`, call `startShareView()` with a canvas and the `payload.userId` from the event. For any other state, call `stopShareView()`.

```javascript
client.on('active-share-change', async (payload) => {
  if (payload.state === 'Active') {
    await stream.startShareView(canvas, payload.userId);
  } else {
    await stream.stopShareView();
  }
});
```

Note that the listener goes on `client`, while the two view methods belong to `stream`, the media stream that `client.getMediaStream()` returns after the session has been joined.